**Does each AWS role session count as a separate actor in Claude's cost report?**

*Our jobs assume the same IAM role many times a day. I expected a row per session when grouping cost by actor. Will I have to merge them myself?*

No merging is needed. In the Claude API's beta Get Cost By Dimension endpoint (`GET /v1/organizations/analytics/cost`), a `federated_actor` (a cloud-platform identity) has a `subject`, the provider's identifier for the caller. On `aws` it is the IAM principal ARN, so one role is one actor across its sessions.

On `gcp`, `subject` is the caller's IAM principal identifier as Google Cloud reports it, such as `serviceAccount:<email>`, `user:<email>` or a `principal://...` URI. The field's type is string or null, so parsers should accept a null value.